**We're trying to get our developers interested in AI tooling, and I'm curious how it took hold elsewhere. At Ramp, how did Claude Code spread through the engineering team?**

It spread from engineer to engineer. Anthropic's customer story on Ramp, the financial operations platform, says that use of Claude Code began as individual experimentation and quickly became a grassroots movement. Austin Ray, Senior Software Engineer at Ramp, described it this way: "Engineers would try it on their own and have such a transformative experience that they felt compelled to share with their colleagues. That initial experience created enthusiasm that spread further across our organization." The story reports that many Ramp engineers used Claude Code daily and nearly 50% used it weekly.